When deviations found at renewal time build up into a pattern, the matter can be passed to the `playbook-monitor` agent, and when a deviation check is needed after signature, it can be passed to `deal-debrief`. Neither is invoked directly by another named agent, because the orchestrator does all the routing. What it routes is the `handoff_request` emitted by Renewal Watcher, the managed-agent template in Anthropic's anthropics/claude-for-legal repository.